**`chatTabEnabled` and `chatAdvancedFileAnalysisEnabled` leaving Beta**

`chatTabEnabled`, the Claude Desktop managed configuration key that allows the Chat tab, and `chatAdvancedFileAnalysisEnabled`, the key for advanced file analysis, stopped being Beta in v1.21459.0 on 2026-07-14. The two features became generally available with that release. The change did not switch them on: availability and defaults stayed as they had been, and both features remained opt-in.